`helm uninstall` is the last of three actions that stop an old beta MCP tunnel install on Helm in Claude Enterprise. The deployment is scaled to zero, the gateway pods are given up to 330 seconds to go away, and then the release is uninstalled. The commands use the old install's default name, `mcp-tunnel`:

```bash
kubectl -n mcp-tunnel scale deployment/mcp-tunnel --replicas=0
kubectl -n mcp-tunnel wait --for=delete pod --timeout=330s \
  -l app.kubernetes.io/instance=mcp-tunnel,app.kubernetes.io/component=gateway &&
  helm uninstall mcp-tunnel -n mcp-tunnel
```

After a timeout, look for a stuck pod with `kubectl -n mcp-tunnel get pods` before repeating them.